**Claude Code agent proxy credentials and their audit events**

A Claude Code agent proxy credential holds a secret that the agent proxy injects into requests Claude Code sessions send to approved external services. Each credential belongs to an agent proxy profile, a named bundle of access policy. Audit events in the Claude Compliance API feed `GET /v1/compliance/activities`, such as `ccr_agent_proxy_credential_created`, carry only credential names and settings, never the secret material. `ccr_agent_proxy_credential_deleted` records a deletion, after which the secret material is removed and can no longer be sent to any host.